# Comparing the Outputs of nf-core/rnaseq: Counts, TPM and the QC Report

An nf-core/rnaseq 3.22.2 run, as documented by the nextflow-development skill in Anthropic's Bio-Research plugin, leaves several files that serve different purposes.

| File | Folder | Contents |
|---|---|---|
| `salmon.merged.gene_counts.tsv` | `star_salmon/` | Raw counts, the input for DESeq2 or edgeR |
| `salmon.merged.gene_tpm.tsv` | `star_salmon/` | Normalized expression as TPM values |
| `*.bam` | `star_salmon/` | Alignments |
| `multiqc_report.html` | `multiqc/` | QC summary |

A `pipeline_info/` folder sits beside `star_salmon/` and `multiqc/` in the results directory.

The skill's reference singles out the two tables as the key outputs, and they differ in normalization: one is raw and the other is normalized. Its R pattern for downstream analysis reads the raw counts file, not the TPM file. With DESeq2 loaded and a `coldata` data frame holding a `condition` factor, the steps are:

```r
library(DESeq2)
counts <- read.delim("salmon.merged.gene_counts.tsv", row.names=1)
coldata <- data.frame(
    condition = factor(c("control", "control", "treatment", "treatment"))
)
dds <- DESeqDataSetFromMatrix(countData = round(counts), colData = coldata, design = ~ condition)
dds <- DESeq(dds)
res <- results(dds, contrast = c("condition", "treatment", "control"))
```

The QC report has a different role, summarizing quality rather than expression. It is also the file that the pipeline's test run is expected to produce. By the reference's estimate, the following command finishes in about 15 minutes and creates `multiqc/multiqc_report.html`:

```bash
nextflow run nf-core/rnaseq -r 3.22.2 -profile test,docker --outdir test_rnaseq
```